**Q: I'm new here. If I start Claude Code without choosing anything special, whose computer runs the commands?**

Yours. Claude Code's default execution environment is called Local. An execution environment is the machine where Claude edits files and runs commands, and with Local that machine is your own computer.

Local gives full access to your files, your tools, and your environment, so it fits everyday work on a project that already lives on your machine. The Cloud and SSH environments are the ones that run code somewhere else: Cloud uses Anthropic-managed VMs or self-hosted environments that your organization operates, and SSH uses a remote machine that you can log in to.